**The `builtinBrowser*` keys in Claude Desktop**

`builtinBrowserEnabled`, `builtinBrowserDefaultDomainPolicy`, `builtinBrowserAllowedDomains` and `builtinBrowserBlockedDomains` are four MDM keys (for plist or registry deployment) that Claude Desktop v2.2553.0 (2026-09-17) added for the built-in browser. The first is a boolean that allows the browser. The second sets the default site policy to `allow` or `block`. The last two are string arrays listing allowed and blocked sites. In local-file or bootstrap JSON configuration, all four sit in one `builtinBrowser` object:

```json
{
  "builtinBrowser": {
    "enabled": "<boolean>",
    "defaultDomainPolicy": "<allow|block>",
    "allowedDomains": ["<string>"],
    "blockedDomains": ["<string>"]
  }
}
```